Hand-built JSON has crept into a genealogy research helper. Its developer needed to place a surname inside an inner object of the request body, found no field for it in the Anthropic Go SDK's params struct, and started gluing strings and braces together.

The request option `option.WithJSONSet()` handles nesting directly. It takes a path and a value, and the path follows sjson syntax (github.com/tidwall/sjson). In this example, the path names the outer object and then the field inside it:

```go
option.WithJSONSet("data.last_name", "Doe")
```

Passed with a request, the option sets `last_name` to `"Doe"` under the body's `data` object. The names `data` and `last_name` are illustrative, so the developer substitutes the object and field that the real request needs. The option writes to the JSON body; for an undocumented parameter in the query string, the Go SDK has `option.WithQuery()`.